Omar maintains a drop-in video lounge for a gaming community, where members arrive and leave all evening. He asks what his page should do when someone enters or walks out. The Video SDK skill in the partner-built Zoom plugin (anthropics/knowledge-work-plugins) counts two Zoom Video SDK events as required for this: `user-added` for participants joining and `user-removed` for participants leaving.

```javascript
client.on('user-added', (payload) => { /* check bVideoOn */ });
client.on('user-removed', (payload) => { stream.detachVideo(payload.userId); });
```

On `user-added`, the app checks `bVideoOn`. On `user-removed`, it passes `payload.userId` to `stream.detachVideo()`, so the departed member's video is detached. The SDK is event-driven, which is why Omar's code must react to these events itself. In the snippet, `client` is the SDK client and `stream` is the media stream fetched after joining.